**It's a catalog part with no drawing, and we don't have our standard quality clauses loaded either. I'm guessing the alternate-source skill can still produce something?**

Correct, it degrades in both cases. Where no drawing exists, as with a commodity or catalog item, the `supplier-escape-to-alternate-source` skill in the Claude for Manufacturing plugin has Claude switch to a specification-based request instead of blocking. When the standard quality clause set is not available, Claude is told to list the clauses found on the current part record and to flag that set as **unverified**.